Some volunteers at a food bank use an app that cannot display forms from a server. The programmer who maintains their donation tool still needs a human to approve clearing the list, and asks what the tool should do when no form is possible.

Those forms come from elicitation, the MCP (Model Context Protocol) feature for asking the user something in the middle of a tool call. For clients that lack it, the `build-mcp-server` skill in Anthropic's `mcp-server-dev` plugin recommends returning text that asks Claude to relay the question and then call the tool again with the answer. A fallback is required because the SDK throws `CapabilityNotSupported` rather than degrading gracefully. The skill's TypeScript example ends this way:

```typescript
return { content: [{ type: "text", text: "Confirmation required. Please ask the user: 'Delete all items? This cannot be undone.' Then call this tool again with their answer." }] };
```